**Q: I've handled software purchasing for years, and I'm wary of marketplace editions being cut-down versions. If we get Claude Enterprise through AWS Marketplace, I take it we lose some of the admin features?**

That isn't how Anthropic describes it. In its webinar "Enterprise Transformation with Claude on AWS: Paths to Production", Anthropic presents Claude Enterprise in AWS Marketplace as the full Claude Enterprise product. It comes with SSO (single sign-on), admin controls, and native integrations. The role that the webinar gives AWS in this option is billing: both seats and usage are billed through AWS.

Among the webinar's four paths to running Claude on AWS, Claude Enterprise in AWS Marketplace is the one it describes as something to "roll out".